The owner of a hotel chain wants automated replies to guest reviews and asks the developer which setup to launch. The developer has a pass rate for each of three setups on the Claude API, plus rough cost and timing figures that the test script printed along the way.

Pass rate alone rarely settles such a choice, because the real question is usually what quality is available at what cost and latency. That makes the token, cost and latency columns part of the answer, and they need metrics hygiene: checking that each performance metric reflects the model under test and not the rig around it. The developer goes through them in turn. Token counts should come from the response's `usage` block, cost from those tokens at the rates of the model each row used, and latency from the final successful request only.